**Threat model: who can influence an agent, and how far it can reach**

Operators of a self-hosted Claude Managed Agents server can sort several settings by the party that each one trusts.

**Repository committers.** An agent can follow skills kept in the `.claude/skills` directory of its session's repositories, which means that commit access there is a way to instruct the agent. `git.repository_skills` (default `true`) controls only whether the server tells the agent to look in that directory. With `false`, an agent that lists the files can still discover a skill and follow it.

**MCP servers.** With workload authorization grants, the server asks an OAuth authorization server for an agent's access token, using entries in `agent_identity.wag.authorization_servers`. An entry's `allowed_step_up_scopes` lists values beyond the credential's scope that an MCP server can request through an `insufficient_scope` error. If the authorization server allows it, any MCP server under the entry can add those values to any agent's token, and no person approves the change. The entry's `urls` prefixes identify the MCP servers that the authorization server protects. A prefix matches whole path segments on the same scheme, host, and port, and a prefix without a path covers every path, so a bare origin is the widest choice.

**Web authors.** To restrict what `web_search` and `web_fetch` read, set `web_tools.allowed_domains` or `web_tools.blocked_domains`, but not both. Neither is set by default.

**Limits on what an agent writes.** `git.allowed_push_refs` names the branches that agents can push to, under `refs/heads/`. An entry with a trailing `/`, such as `refs/heads/agent/`, opens every branch beneath it, while other entries open one branch each. Branch deletions and changes to anything but a branch, tags included, are refused in every configuration.